In a language-exchange tutoring app, the code rebuilds its tool list on every request and enables reuse of the consulting model's history only once a lesson passes ten messages. Since that change, some lessons fail with a 400 error right after the tenth message.

The setting involved is the `caching` field of the advisor tool (beta, header `advisor-tool-2026-03-01`), which caches the advisor model's transcript between calls. Flipping it off and on inside a conversation has two costs. It causes cache misses, and each flip is an edit to `tools`, which can make the next request return a 400 error.

Decide at the start of the lesson and send the same definition throughout. Lessons expected to make roughly three or more advisor calls get `"caching": {"type": "ephemeral", "ttl": "5m"}` from the first request, and short ones go without it until they end.